A product manager at a medical billing company likes getting diagnosis codes from notes, but his claims also need codes for procedures, drugs and supplies, and his team would like help auditing finished work. He asks whether the same tool handles those jobs.

The ICD-10-CM Coding Skill extracts billable ICD-10-CM diagnosis codes from clinical notes. Its README describes the rest as still to come: further code-system skills, namely procedure coding and drug/supply coding, and a coding-audit workflow will slot in alongside the skill as they are built. They would sit in the same Claude for Healthcare plugin, in the anthropics/healthcare GitHub repository.

For planning, he can evaluate the skill for diagnosis coding and treat procedure coding, drug/supply coding and the audit workflow as later additions. The plugin is experimental and under active development, provided as-is for evaluation against test/sandbox systems.